**`spaceId` and `parentId` in Confluence Cloud v2 request bodies**

`spaceId` and `parentId` are body fields in Confluence Cloud v2 requests, for example when creating a page with `POST /api/v2/pages`. Although their values are numeric IDs, they must be sent as strings and not as JSON numbers. The confluence-api skill's endpoint reference in Anthropic's claude-tag-plugins repository gives a failing case: an unquoted number returns a `400`.

```
{"spaceId": 123}      returns 400
{"spaceId": "123"}    string form that v2 requires
```